An IT helpdesk agent makes dozens of tool calls per ticket. Its builder would like the API to condense the history after every fiftieth call, or perhaps once an hour.

Threshold compaction, the automatic summarization beta in the Claude Messages API, cannot count calls or minutes. Its `trigger` is an object, and `input_tokens` is the only supported `type`. The builder instead picks an input token count, at least 50,000, that matches a heavy ticket. The edit goes in `context_management.edits`, with the beta header `compact-2026-01-12`:

```python
response = client.beta.messages.create(
    betas=["compact-2026-01-12"],
    model="claude-opus-5-6",
    max_tokens=16000,
    messages=messages,
    context_management={
        "edits": [
            {
                "type": "compact_20260112",
                "trigger": {"type": "input_tokens", "value": 150000},
            }
        ]
    },
)
```

The value shown in this Python call, 150,000, is also the default. For control over the exact moment a summary is written, Claude Platform offers on-demand compaction, where the application decides.